**Q: What does Hebbia actually do with Claude?**

Claude powers the Hebbia platform, which analyzes vast amounts of complex documents and turns them into actionable insights for knowledge workers. The Hebbia case study says the need is particularly acute in finance and law. Workers in those fields have to go through thousands of dense documents to make critical decisions, and reaching those decisions takes multiple steps of reasoning. Hebbia's platform uses Claude to handle that analysis across the document set.